**Timestamp and actor fields on a federation rule**

`created_at`, `created_by_actor_id`, `updated_at`, `updated_by_actor_id`, `archived_at` and `archived_by_actor_id` are fields of the workload identity federation rule returned by the Claude API's Get Federation Rule endpoint, `GET /v1/organizations/federation_rules/{federation_rule_id}`. They form three pairs of a timestamp and an actor ID, for creation, update and archiving. In the example response, `created_at` is `"2024-10-30T23:58:27.427722Z"` and `archived_at` is `"2019-12-27T18:11:19.117Z"`.